**Q: What happens in a claude-for-legal SaaS review if our playbook's preferred term doesn't hold up under the law that governs the contract?**

The saas-msa-review skill handles this with its jurisdiction delta check. The check exists because a playbook applies one governing-law preference globally, while enforceability varies materially. Claude is told to compare the SaaS contract's actual governing law against the top divergences before accepting playbook positions at face value. Where there is a conflict, the skill supplies this flag: "Your playbook prefers [X], but this contract is governed by [Y] law where [X] is [unenforceable / restricted / subject to statutory override]. `[jurisdiction — verify]`"